**Where's the setting for how much Claude does on its own? And where do I switch models? (Claude Desktop, Code tab)**

The first setting is the permission mode, which determines how much autonomy Claude has. You can reach it in two places: the mode selector in the row beneath the prompt box, or the **Permission mode** option in the prompt box's **+** menu.

Models are chosen in that same row. Look toward its right end for the model picker. Neither choice is final, because both the permission mode and the model can be changed while the session is underway.